**New to this: what does "chain of custody" require for data I pull from Anthropic's Compliance API? Is saving the JSON enough?**

The records alone don't show where they came from. For chain of custody, store each export together with provenance metadata, meaning details about its origin. Keep four items:

- **Source endpoint**, for example `/v1/compliance/activities`.
- **Query parameters** that you sent, such as `limit=5000` and the `before_id` value.
- **Run timestamp** of the export.
- **Content hash** of each record.

The hash is per record, not per run. Your own code computes it, since the Compliance API list endpoints return no checksum.